# Briefing: Zoom Contact Center Address Book Scopes

**Subject.** The granular OAuth scopes for Zoom Contact Center address book endpoints, as listed by the Zoom plugin in Anthropic's knowledge-work-plugins repository.

**Level and prefix.** Every address book scope starts with `contact_center` and is listed with the `:admin` level alone. This contrasts with Zoom's Conference Room Connector scopes, which the plugin's reference gives in both `:admin` and `:master` forms.

**Address books.** An app gets a single book with `contact_center:read:address_book:admin` and lists books with `contact_center:read:list_address_books:admin`. It creates one with `contact_center:write:address_book:admin`, changes one with `contact_center:update:address_book:admin` and removes one with `contact_center:delete:address_book:admin`.

**Units and contacts.** These are two further resources, `address_book_unit` and `address_book_contact`. Each takes the actions `read`, `write`, `update` and `delete`, giving scopes such as `contact_center:update:address_book_unit:admin` and `contact_center:write:address_book_contact:admin`. Listing is handled apart from getting: units are listed with `contact_center:read:list_address_book_units:admin` and contacts with `contact_center:read:list_address_book_contacts:admin`.

**Custom fields.** This resource is the exception on listing, because the reference shows no dedicated list scope for it. One scope, `contact_center:read:address_book_custom_field:admin`, serves three endpoints: getting an address book's custom field, listing an address book's custom fields, and listing a contact's custom fields. The remaining custom field endpoints use these scopes for create, update and delete:

```
contact_center:write:address_book_custom_field:admin
contact_center:update:address_book_custom_field:admin
contact_center:delete:address_book_custom_field:admin
```